Kwame maintains a nonprofit's reporting scripts and is adding a step where Claude creates the treasurer's spreadsheet. He remembers that such requests opt in to some beta features, but not which ones or how to pass them.

The Claude Cookbook notebook "Claude Skills for financial applications" (October 15, 2025) sends three betas with its Skills requests: `code-execution-2025-08-25`, `files-api-2025-04-14` and `skills-2025-10-02`. In the Anthropic Python SDK they are passed as a list of strings in the `betas` parameter of `client.beta.messages.create`:

```python
response = client.beta.messages.create(
    model="claude-sonnet-5-5",
    max_tokens=4096,
    container={"skills": skills},
    tools=[{"type": "code_execution_20250825", "name": "code_execution"}],
    messages=[{"role": "user", "content": prompt}],
    betas=[
        "code-execution-2025-08-25",
        "files-api-2025-04-14",
        "skills-2025-10-02",
    ],
)
```

Each name ends in a different date, so Kwame copies all three exactly. His `skills` list holds entries like `{"type": "anthropic", "skill_id": "xlsx", "version": "latest"}`, the Excel skill.